**Q: Can my SKILL.md for Agent Skills just be plain Markdown instructions? I've written a nice page of steps and assumed that was enough.**

Not quite. The Agent Skills format requires `SKILL.md` to have two parts in a fixed order: YAML frontmatter first, then Markdown content. Frontmatter is a block of YAML fields at the top of the file, placed between two `---` lines, and it carries the skill's metadata. Your page of steps becomes the Markdown body that follows it. Add a block like this above your text:

```markdown
---
name: skill-name
description: A description of what this skill does and when to use it.
---
```

Your existing instructions then go below the closing `---` line. A `SKILL.md` that has only Markdown and no frontmatter doesn't meet the specification.